Duplicate "turn declined" alerts from a Claude Managed Agents session may trace back to one refusal and not several. A refusal ends the turn and leaves the session idle, and the `session.status_idle` event reports it. Under one condition, subsequent idle events can repeat a refusal that your application has already seen: the session uses async tools. If yours does, write the refusal handler so that it allows for repeats and doesn't take each marked idle event as a fresh decline by a safety classifier.